A dental group's second office tries to approve a scheduling assistant's OAuth app and is turned away. The first office approved last week without trouble. The vendor had created a separate customer record for each office, and both offices selected the same Claude organization.

The assistant uses Linked billing, in beta on the Claude API, which connects a customer's Claude organization to a user profile, the record in the developer's organization that stands for a customer. Within one app the link is one-to-one. An organization can link to only one of the developer's profiles, and a profile can link to only one organization. When a customer selects an organization that is already linked to another of the developer's profiles, the approval is refused with `user_profile_already_linked`. Offices that share one Claude organization should share one profile.